**How to Start Using the Samsara MCP Plugin with Claude**

Samsara MCP is the Claude marketplace plugin that links Claude to a Samsara account for fleet operations. These steps follow the requirements and capabilities in its listing.

**1. Have MCP access enabled.** An administrator in your organization must turn on MCP access. Note as well that usage may count toward your organization's Samsara plan and AI credits.

**2. Sign in.** You authenticate with your own Samsara account, and the sign-in method is OAuth. Your Samsara role-based permissions carry over, so Claude sees only what you can already see in the Samsara dashboard.

**3. Ask for a weekly report.** The plugin supports weekly reports in five areas: safety, compliance, dispatch, maintenance and fuel. Once a report arrives, you can ask follow-up questions on any number in it. You might, for instance, request the weekly fuel report and then ask Claude about one figure that stands out.

**4. Schedule work that repeats.** The listing gives two examples of recurring work you can schedule: a Monday safety review and a pre-dispatch check.

**5. Set up alerts.** Alerts are for the things you need to catch early. Hours of service violations, safety events and vehicle faults are the examples that the listing names.

Because access follows your role, two colleagues with different Samsara permissions may find that Claude can see different data for each of them.